**Walkthrough: from repository state to one commit in claude-agent-sdk-python's `commit.md`**

The body of `.claude/commands/commit.md`, a Claude Code custom slash command kept in the claude-agent-sdk-python repository, can be read top to bottom as a short sequence. The command is described as "Create a git commit", and its body first gathers information and then gives an instruction.

1. **Status.** The first Context line is labelled "Current git status" and uses !`git status`. An exclamation mark before a command in backticks is the syntax that pulls repository state into the command.
2. **Changes.** Next, !`git diff HEAD` supplies the current diff, which the label says covers staged and unstaged changes.
3. **Branch.** The current branch comes from !`git branch --show-current`.
4. **History.** Recent commits come from !`git log --oneline -10`, the last of the four Context lines.
5. **Task.** With that information placed above it, the instruction to Claude follows:

```
## Your task

Based on the above changes, create a single git commit.

You have the capability to call multiple tools in a single response. Stage and create the commit using a single message. Do not use any other tools or do anything else. Do not send any other text or messages besides these tool calls.
```

The words "the above changes" refer back to what the Context lines show. Claude is asked to base exactly one commit on those changes, and to stage and commit within the same message by making several tool calls in one response. The instruction also bars other tools and other actions, and it leaves no room for explanatory text, since the message is to contain only the tool calls.